A small studio making a screenwriting tool wants its 25 early supporters to try the new "log in with your Claude account" button before launch. The developer plans to paste in all of their email addresses.

The full group won't fit. A new Sign in with Claude OAuth app (a beta feature) starts in testing, where only its test users can sign in, and the **Test users** list holds up to 10 people. The person who created the app is already a test user.

To add people, open the app's **Settings** tab in the Claude Console, find **Test users**, enter each Claude account email address, click **Add**, and then click **Save changes**. The studio should pick a handful of supporters for this stage. To reach all 25, it publishes the app for review. Once the status reads **Active**, any Claude user can sign in.